To get the remainder of a cut-off streamed answer from a Claude 4.6 or later model, send a new Messages API request with a user message that quotes the saved text and asks for the rest. In this Python SDK example with `claude-opus-5-6`, `partial` holds the text received before the error:

```python
client = anthropic.Anthropic()
partial = "..."  # text saved before the error

with client.messages.stream(
    model="claude-opus-5-6",
    max_tokens=1024,
    messages=[{
        "role": "user",
        "content": f"Your previous response was interrupted and ended with {partial}. Continue from where you left off.",
    }],
) as stream:
    for text in stream.text_stream:
        print(text, end="", flush=True)
```

The `content` string follows Anthropic's sample continuation prompt.